**`timeout` in an MCP server's configuration entry (Claude Code)**

`timeout` is set in an MCP server's configuration entry, and its value is in milliseconds. A longer value gives more time for an answer when the server asks for input through elicitation during a tool call. Raise it if calls in Claude Code's non-interactive mode time out with the server's question unanswered. This entry allows 10 minutes:

```json
"timeout": 600000
```